**I keep seeing long terminology.hl7.org addresses in FHIR examples and I can never remember them. Is there a pattern, and which ones would I need for encounters, observations and conditions?**

There is a pattern. The four HL7 terminology code systems listed in the fhir-developer skill, part of Anthropic's Claude for Healthcare plugin, share the prefix `http://terminology.hl7.org/CodeSystem/` and differ only in the final segment:

- v3-ActCode: `http://terminology.hl7.org/CodeSystem/v3-ActCode`
- Observation Category: `http://terminology.hl7.org/CodeSystem/observation-category`
- Condition Clinical: `http://terminology.hl7.org/CodeSystem/condition-clinical`
- Condition Verification Status: `http://terminology.hl7.org/CodeSystem/condition-ver-status`

Watch the spelling in two places. The last one shortens "verification" to `ver`, and `v3-ActCode` has capital letters while the other three segments are lowercase. The skill uses the v3-ActCode system for `Encounter.class`, for example with the code `AMB` for ambulatory (outpatient) visits.